# The `anthropic_access` activity in the compliance activity feed

The Claude API endpoint `GET /v1/compliance/activities` returns a paginated list of compliance activities for the authenticated tenant. One of its activity types, `anthropic_access` (the `AnthropicAccess` object), records that an Anthropic employee accessed customer data under a permitted access reason.

**When and by whom.** The optional `accessed_at` field is a date-time giving when the data was accessed. The optional `accessor_department` field names the team or department of the employee who accessed it.

**Which resource.** The optional `resource_details` object has two fields. Its `type` is the kind of resource, for example "message", which means a Messages API request. Its `id` is the identifier as the organization knows it, such as the tagged ID "msg_01HX...". Some records name no resource. More kinds will be added, so a client should accept any `type` value.

**Where the data belongs.** `workspace_id`, such as "wrkspc_01HX...", is not set when the data is not attributed to a workspace. `user_profile_id`, such as "uprof_01HX...", is present only when the data was created under a user profile. The field `workspace_uuid` holds the workspace's ID as a UUID and is deprecated in favor of `workspace_id`.

**The transparency log.** When the activity was ingested through the tamper-evident transparency log, `transparency_log_leaf_index` gives that log's org-scoped leaf index for it. Activities recorded before transparency-log coverage, or outside it, have no index. The number is an unverified lookup hint, and its presence is never evidence that the activity is in the log. Before treating an activity as tamper-logged, verify it through the log's inclusion proof.